**Installing packages on the first day**

A platform engineer has just set up Claude in his team's Slack workspace. He expects Claude to install libraries while fixing bugs, and he has begun typing out every package download host by hand.

He may not need most of that list. Claude Tag sessions run on an environment, and each environment has a network access level that acts as one of the layers allowing outbound traffic from an Anthropic-hosted sandbox. A new environment defaults to **Limited access**, which already covers a documented set of package registries and developer hosts. He should compare his list against that set before adding anything.

To set the level, an admin opens the **Cloud environments** page in admin settings at https://claude.ai/admin-settings. Requests admitted only by this setting are sent without credentials.